The `routines.md` template in Anthropic's oncall-kit gives one rule for every schedule in its routines, the standing instructions a human pastes into a channel for Claude: include a timezone. Its example is "9am {{TZ}}", where `{{TZ}}` is a placeholder for the team's timezone. A schedule written without one defaults to UTC. The template's own weekly handoff routine follows the rule, with the schedule `{{Monday at 8am {{TZ}}}}`.